A sales assistant named Tomás asks Claude to summarize a Slack channel that his manager mentioned, and Claude can't reach it, although his Slack connection works for other channels. Tomás has no access to that channel in Slack itself, and that explains the result. Connectors, which link Claude to outside apps and services, make Claude inherit each person's permissions from the connected service. Any file, channel or record that Tomás can't open in the original system is equally out of reach from Claude. The fix is to get access in Slack, where the permission lives.

One case works differently. A custom connector that uses a shared credential doesn't follow each person's own permissions. It reaches whatever that shared credential can access.